The admin-set default model on Claude Enterprise plans is the model that new conversations start with. It applies across three places: chat, Cowork, and Claude Code. Anthropic's changelog entry of July 1, 2026 gave the reason for the setting as making sure "routine work doesn't default to the most expensive option." It was announced together with model entitlements, the beta feature that controls which models and effort levels users can access.